**Q: Two prompts in Claude Desktop don't match my settings. The Bypass permissions confirmation still shows, and our custom text is missing from the plugin install warning. Can I fix that with the same keys?**

Those keys don't change either prompt in a local session of the Code tab.

The Code tab has its own confirmation for Bypass permissions mode, and `skipDangerousModePermissionPrompt` doesn't skip it. The warning users see when they install a plugin doesn't include the message you set in `pluginTrustMessage`.

Both results come from the Code tab replacing the terminal interface. The two Claude Code settings still apply in the terminal, so you can leave them set.